**Pattern `image_url_resigned`, kind `media_content_changed`**

This pair of labels applies to an image or document loaded from a URL whose block changed, or whose bytes no longer match the first fetch. The Claude API's preserved thinking check, which confirms that the conversation before a replayed `thinking` block is unchanged, compares the bytes and not the URL string. A rotated URL that serves the same bytes is therefore fine. For content referenced across turns, send a `file_id` or base64 from the first request; converting an earlier block away from a `url` source is itself an edit.